A developer at a freight company receives a Claude API request from a colleague. It has a status value on a tool result and lists a tool named `wait_20261101`. Her Java project, pinned to an early December 2026 build of the SDK, has no types for either, so she has been patching the JSON by hand.

Both items belong to async tools, which the Anthropic Java SDK (`anthropic-sdk-java`) added in version 3.19.0, released on 2026-12-09. That release introduced three things for the feature:

- `status` on tool results
- the `wait_20261101` tool
- `capabilities.async_tools`

Versions before 3.19.0, such as 3.18.0 from 2026-12-07, did not have them. Moving her dependency to 3.19.0 or later gives her the SDK's own support for all three and lets her remove the hand-edited JSON.